**Q: I'm new to this. My skill's main file is getting long, and the header block at the top has a lot of fields. Can either of those be too big when my MCP server hands the skill to Claude?**

Both can. For a skill served to Claude from an MCP server through the Skills extension, the `SKILL.md` file is limited to 1 MB. The header block, called the frontmatter (it holds fields such as `name` and `description`), is limited to 32 KiB, measured as JSON.

Watch out when you test: Claude Code skips the 32 KiB frontmatter limit for a server you add directly, such as with `claude mcp add`. A skill that loads there hasn't proven it fits, so measure the frontmatter yourself.